The status of the Claude citations feature is stable, and all active Claude models support it. Citations return the exact passages in your documents that support each claim in an answer. Supported model IDs include `claude-fable-5-2`, `claude-mythos-5-2`, `claude-opus-5-6`, `claude-sonnet-5-6`, `claude-haiku-5-5`, `claude-haiku-4-5-20251001` and `claude-opus-4-5-20251101`, which span the Fable, Mythos, Opus, Sonnet and Haiku lines.